The book-of-record question in the estate-and-tax-brief skill, from Anthropic's Claude for Financial Advisors plugin, asks the advisor which of two overlapping systems to trust for a household. Claude is to ask it as soon as the first name search returns, whatever came back: a match, several candidates (which go into the same question), nothing at all, or an unreadable error. Until the advisor answers, reading or searching the second system is forbidden, even when the name didn't resolve in the first, because which system holds the household is the advisor's to say.